On the cluster that Oluwaseun looks after, the isolated container runtime was registered long ago under an in-house name. He is now adding pods for Claude agent sessions and has to make sure that they run under it.

The `cma-sandboxes` Helm chart for Claude Managed Agents self-hosted sandboxes reads this from `runtimeClass.name`, the Kubernetes RuntimeClass that sandbox pods run under. Its default is `gvisor`. To see what his cluster offers, he runs:

```sh
kubectl get runtimeclass
```

He then puts the name of the gVisor class, or of another sandboxed runtime, in `runtimeClass.name` in his settings file.

EKS behaves differently. With `platform: eks`, the chart itself creates the RuntimeClass for the `runsc` node group, the group of nodes where gVisor's `runsc` is installed as a containerd handler. An administrator who does not want the chart to create it sets `runtimeClass.create` to `false`.